**I'm new to this. My app replaces old messages with a short summary to save space and keeps the last few turns untouched. Why does the Claude API reject the thinking in turns I never edited?**

The turns you kept are intact, but what came before them is not. On Claude models with preserved thinking, the API applies a prefix check, which a thinking block fails when earlier content such as the system prompt, tools, or messages has changed. Once your own code summarizes or cuts the older turns, the messages that the kept thinking originally followed are gone. The thinking in a kept turn then fails the check, and the request can get a 400 error. To continue, remove that thinking or send `"drop_block"`.